**New members start here**

**New members start here** is an option that Claude for Government release 2026.11.05.1 added to Anthropic-managed seat tiers. While it is on, new members in no mapped group start on that tier or get no seat. The release also made group mappings, which tie a directory group to a seat tier, apply at first sign-in for members the directory has already synced with that email. If the mapped tier or the **New members start here** tier is full, a member who signs in gets no seat, and directory sync (SCIM) doesn't add or re-enable the member.